An immuno-oncology postdoc has a hunch about how immune cells sit around tumors, and testing it has meant three separate chores: labeling cells by eye, mapping where they are, and checking outcomes across many patients. The Owkin connector in Claude covers all three through Pathology Explorer, Owkin's AI agent for H&E slides from the TCGA database. It detects cell types in pathology images automatically, analyzes tumor micro-environments spatially, and lets researchers validate hypotheses with survival analysis at the level of a whole cohort. With the connector set up and an Owkin platform account in hand, the postdoc can move from one step to the next by asking Claude, for instance whether the density of a given cell type is associated with overall survival in a TCGA cohort. The integration is for Research Use Only.